# Keeping Track of Organizations During EFS Setup

An admin who sets up Enterprise Frontier Safeguards (EFS) for a company's customers on Claude Platform deals with more than one organization, and the Verification Portal can add to the count. Knowing which organization does what prevents work from landing in the wrong place.

**Two roles, two organizations.** One organization carries customer traffic. A different one holds the company's internal use of Claude. Workspaces do not provide this separation; a pair of workspaces under a single organization falls short.

**One set of terms.** Acceptance happens at portal.anthropic.com, on the **Enterprise Frontier Safeguards** card under **Programs**. Those terms apply to the company's own use of EFS as well as to its customers' use. Another terms card in the portal concerns separate terms. After accepting, the admin keeps following the EFS card's setup steps until they hand off to the Claude Console.

**What the portal may create or link.** Two cases are worth telling apart:

1. The setup steps create or link the *internal* organization. This link is permanent, so it deserves a careful look before the admin continues.
2. The portal creates or links another organization *for customer use*. From then on, that organization is where the remaining setup steps take place.

Suppose an admin signs in from the company's original organization and the portal creates a new one for customer use. The admin selects the new organization in the Claude Console and does the access check, bucket connection and workspace creation there.

One situation calls for a halt. If the company's organization processes protected health information (PHI) and the portal offers no other organization, the admin stops and asks the Anthropic account team.